`api_actor` is the actor type under which Plugins API writes appear on a Claude Enterprise organization's Compliance API Activity Feed. The actor stands for the API key that made the write and carries the key's `apikey_` ID. The same actor shows up in `created_by` on the plugins and versions that the key creates. A write that changes no field or setting records nothing on the feed.